`session` is the `pool_mode` value that takes PgBouncer out of transaction mode while keeping it in front of a self-hosted Claude Managed Agents database, as preparation for 0.20.0. Set it in `pgbouncer.ini` or in your provider's settings, and include any override for your database or user. The second step is to reconnect the servers. If PgBouncer changes mode without restarting and the servers aren't restarted either, some API requests fail and sessions can stop answering for several minutes.